One unrestricted path to Claude can undercut a limit enforced elsewhere in a product. If the builder's API lacks the restriction that its web app applies, the offering might still be promptable instead of non-promptable, the class that requires product-enforced limits. Builders should therefore look for any other route to Claude that bypasses the limit, a guardrail known as checking for workarounds.